Fable, Mythos and Opus models all appear among those supporting Claude's computer use tool. The Fable entries are `claude-fable-5-2`, `claude-fable-5-1` and `claude-fable-5`; the Mythos entries are `claude-mythos-5-2`, `claude-mythos-5-1` and `claude-mythos-5`. Opus contributes `claude-opus-5-6`, `claude-opus-5-5`, `claude-opus-5`, `claude-opus-4-8`, `claude-opus-4-7`, `claude-opus-4-6` and `claude-opus-4-5-20251101`. Support means at least one tool version works, not that every version works on every model.